Fatima notices that a month of journal entries is missing from a revenue workbook. To fill the gap by hand, she would divide earlier entries line by line to figure out how her predecessor allocated revenue among product lines, then copy those ratios forward.

Claude in Excel learns patterns from existing data and applies them to new entries. The Claude Academy tutorial on an ASC 606 revenue recognition model shows this. There, Claude analyzed the July and August journal entries, identified a revenue split of 80% Platform / 12% Support / 8% Services, and used that split for the September entries it added. Those percentages came from that workbook's data. Fatima asks Claude in the sidebar to address her missing entries, reviews the math and the recommended fix, and confirms before anything changes.